Every morning, a chat bot at a game studio posts the studio's Claude rate limits, sorted by kind. Following an upgrade to Claude API version `2026-10-21`, the filtered requests still work, but the bot can't find the label that it prints beside each limit.

Only the response side changed. In `2026-10-21`, the Admin API returns `group.type` where it used to return `group_type`. This holds for listing organization rate limits, for listing workspace rate limits, and for the response to setting a workspace's rate limits. The old field is no longer included, so the bot must read `type` from inside `group`.

A global find-and-replace would overshoot. The `group_type` query parameter on the rate-limit list endpoints is unchanged, so the bot's filter keeps its current name while its parsing code adopts the new one.